An internal admin page for a shipping company's Claude agents will manage their custom abilities, such as formatting a packing list. The developer drew a single flat table, then got stuck on where revisions of an ability should go.

The Claude Skills API models this in two levels. Skills live at `/v1/skills`, and each skill's versions are nested at `/v1/skills/{skill_id}/versions`. The same four operations exist at both:

| Action | Skill level | Version level |
| --- | --- | --- |
| Create (`POST`) | CreateSkill | CreateVersion |
| List (`GET`) | ListSkills | ListVersions |
| Get (`GET`) | GetSkill | GetVersion |
| Delete (`DELETE`) | DeleteSkill | DeleteVersion |

Get and delete address one item, at `/v1/skills/{skill_id}` or `/v1/skills/{skill_id}/versions/{version}`. The admin page therefore fits as a skills table with a versions table inside each row. The Skills API is out of beta and takes no beta header.